**Do I need a separate message for every file I give code execution?**

I've uploaded twelve CSVs through the Files API and have twelve file IDs now. My plan was to send them to Claude one message at a time and ask my question at the end, which feels clunky. Is there a neater way with the Messages API?

**Answer:** One message is enough. Add one `container_upload` block per file, each holding that file's ID, and put all of the blocks in the same message as your question. For your twelve CSVs, that means twelve `container_upload` blocks alongside the question. The files are then loaded onto the code execution container, the environment on Anthropic's side where Claude runs its Python, and Claude's code can open them there.